**Troubleshooting a Managed Agents integration in the Claude PHP SDK**

These entries cover problems in PHP applications that use Claude Managed Agents through `$client->beta`.

**PHP cannot find `BetaManagedAgentsAgentParams`.** Check the `use` line. This class, which identifies an agent by ID and version when a session is created, lives in `Anthropic\Beta\Sessions`. Toolset classes such as `BetaManagedAgentsAgentToolset20260401Params` and `BetaManagedAgentsAutoPolicy` are the ones in `Anthropic\Beta\Agents`.

**A session has no credentials for its MCP server.** Declaring the server on the agent supplies no authentication. Credentials are stored in a vault, and the session attaches that vault through `vaultIDs`:

```php
use Anthropic\Beta\Sessions\BetaManagedAgentsAgentParams;

$session = $client->beta->sessions->create(
    agent: BetaManagedAgentsAgentParams::with(id: $agent->id, version: $agent->version),
    environmentID: $environment->id,
    asyncTools: ['type' => 'enabled'],
    vaultIDs: [$vault->id],
);
```

**The agent has no web fetch or web search.** Look at its agent toolset. A definition like this one applies the auto permission policy by default and disables both web tools on purpose:

```php
BetaManagedAgentsAgentToolset20260401Params::with(
    defaultConfig: BetaManagedAgentsAgentToolsetDefaultConfigParams::with(
        permissionPolicy: BetaManagedAgentsAutoPolicy::with(),
    ),
    configs: [
        BetaManagedAgentsWebFetchToolConfigParams::with(enabled: false),
        BetaManagedAgentsWebSearchToolConfigParams::with(enabled: false),
    ],
)
```

Set `enabled` to true only when the job needs the web. An MCP toolset can remain next to this entry in `tools`.

**The webhook handler throws `Anthropic\Core\Exceptions\WebhookException`.** The exception comes from `$client->beta->webhooks->unwrap(file_get_contents('php://input'), getallheaders())`, which verifies the signature using `ANTHROPIC_WEBHOOK_SIGNING_KEY` and returns a typed event when the check passes. Confirm the key's value and that both arguments are passed as shown.